**Q: We're giving our Claude Code self-hosted Agent Proxy a different address. The current certificate is still valid, so I can keep it, right?**

The proxy needs a certificate that names the new address. When the address changes, repeat the setup step that points runners at the Agent Proxy, this time with such a certificate.

A new listener certificate also means a new serving certificate authority (CA), because the CA script deletes the serving CA's key. On a VM, set `PROXY_SAN` in the script to the address that runners connect to. Add the new CA beside the old one on every runner, and replace running runners, which interrupts their sessions, before you restart the proxy with the new files.